The `Type` field of a SEP file classifies a Model Context Protocol (MCP) proposal. Under SEP-1850, the PR-Based SEP Workflow created on 2025-11-20, it takes one of three values:

```markdown
- **Type**: Standards Track | Informational | Process
```

SEP-1850 is an example of the third kind, since its own type is Process. The proposal is Final and stands as a historical record, so changes to the protocol after finalization are not captured in it.